To learn whether your own Claude Code mod blocked Claude Code from reading settings, compare the reason printed in the debug log with the strings in your mod's code. The log line reads `settings.read: refused to the engine (engine: $.settings.read: <reason>); the settings' own values stand`. If the parenthesized reason exists in your code, your hook is responsible; if it doesn't, check your other mods. The reason appears there when a `settings.read` hook refused by returning `{ deny: reason }`.